**Custom data retention controls (Claude Enterprise plans)**

Custom data retention controls are configurable settings for data retention on Claude Enterprise plans. Anthropic documents them in the Privacy Center article "Configure custom data retention controls for Enterprise plans", found at privacy.claude.com in the Commercial Customers collection. Although that collection spans the API, the Console, and the Team and Enterprise plans, the title of this article names Enterprise plans specifically.